**The `io.modelcontextprotocol/tasks` extension in Claude Code requests**

The MCP tasks extension defines the messages a Model Context Protocol server sends to answer a long-running `tools/call` with a task. On a protocol revision 2026-07-28 connection, every request from Claude Code carries its client capabilities at `params._meta["io.modelcontextprotocol/clientCapabilities"]`, with `"io.modelcontextprotocol/tasks": {}` under `extensions`. This excerpt shows the relevant part:

```json
{
  "params": {
    "_meta": {
      "io.modelcontextprotocol/clientCapabilities": {
        "extensions": {
          "io.modelcontextprotocol/tasks": {}
        }
      }
    }
  }
}
```

A `tools/call` request that can't become a task leaves the extension out.